An independent consultant spends Friday afternoons on paperwork. He rereads what was said in the week's calls, lists who agreed to do what, writes recap messages, and hunts for the one conversation in which a client's finance director raised a budget concern. His calls are already recorded with tl;dv, the AI notetaker and meeting recorder for Google Meet, Zoom and Microsoft Teams.

According to its marketplace listing, the tl;dv connector for Claude lets users hand over these kinds of chores. A user can ask Claude to pull meeting minutes, extract action items and decisions, and draft follow-ups. The listing also says that meeting history can be searched by topic, client or speaker. For the budget remark, the consultant has three routes: the subject that was discussed, the client's name, or the person who spoke. The connector works through read access to what tl;dv has already captured.